"Low coverage" is the flag that the `discover-brand` skill in Tribe AI's Brand Voice plugin tells Claude to put on a discovery when all searches return empty results. Along with the flag, Claude is to suggest two remedies: the user can provide documents manually, or check the platform connections. The rule is one of the skill's error-handling instructions for its search for brand materials.